Marta maintains the infrastructure for a recipe-planning app. She switched her active profile to a staging identity, yet Terraform still authenticates with an old key that she exported in her shell last week.

The Anthropic Terraform provider explains this through its lookup order. It stops at the first credential it finds:

1. `profile`, `api_key`, or `auth_token` in the provider block.
2. The `ANTHROPIC_API_KEY` environment variable.
3. The `ANTHROPIC_AUTH_TOKEN` environment variable.
4. The profile named by `ANTHROPIC_PROFILE`.
5. The federation environment variables.
6. The active profile.

Her exported `ANTHROPIC_API_KEY` sits in second place, and the active profile comes last, so the key wins. Setting `ANTHROPIC_PROFILE` would not help while that variable exists, because it ranks fourth. Marta can unset the variable, or set `profile` in the provider block, which is checked before any environment variable.